**Deployment pause, deployment archive, agent archive**

Deployment pause in Claude Managed Agents (beta) prevents new scheduled runs while leaving manual runs available. Deployment archive goes further and ends the schedule permanently. Agent archive is a third operation that can look like a stop button. None of the three halts a session that is already running. Such a session continues, and stopping it starts with sending the `user.interrupt` event, which cuts off the model response.